Finance asked Daniel, a platform lead, why the monthly cap on automated reviews for one repository no longer matches the budget sheet, and what the cap used to be.

Both figures are in the Compliance API activity feed (`GET /v1/compliance/activities`). In a `claude_code_review_repository_updated` activity, `monthly_limit_usd_cents` is the repository's monthly Claude Code Review spend limit after the change, and `previous_monthly_limit_usd_cents` is the limit before it. Both are in US cents, so this excerpt shows a rise from $100 to $250:

```json
{
  "previous_monthly_limit_usd_cents": 10000,
  "monthly_limit_usd_cents": 25000
}
```

The previous value is absent when no limit was set. An absent `monthly_limit_usd_cents` means the repository has no limit of its own, which doesn't make it uncapped. The organization's default then applies if one is set, and Daniel finds it in `repo_monthly_limit_usd_cents` on the `claude_code_review_config_updated` activity.